Applications that attach images or documents by link sometimes regenerate the link between turns, so an old message in a Claude API conversation carries a new address. Thinking blocks replayed after that message keep verifying as long as the file behind the address is byte-for-byte the same. The preserved-thinking prefix check, which detects edits to earlier conversation content, does not fail on a rotated or re-signed URL under that condition.